The pre-move checklist for Claude Desktop on 3P, the desktop app on a third-party inference provider, lists what each user does in claude.ai beforehand:

- Download Word, Excel, PowerPoint, and PDF files Claude created, and export artifacts needed in another format.
- Gather the original files uploaded to projects and chats, which don't come over.
- Copy memory and Instructions for Claude (Instructions in the newer Settings layout) into a local file.
- Download skills you built from Customize > Skills.
- Note the connectors you use, so you can ask for missing ones.